`run_subagent` and the `delegate` dispatch in `app/orchestrator.py` still work for `diagnostics` after the support-desk as-tool run in Anthropic's single-agent-loop-kit, although the router's enum no longer offers that agent. Together they form the old delegation route, which the change of 2026-10-09 replaced by calling `diagnostics` as a tool. Step 4 of the kit's process says to delete the old route once such a change is kept. The person kept the change and chose to leave the route in the code.